**Q: I'm new to Zoom Video SDK. How does it know who's allowed into a video session, and can my web page handle that itself?**

Zoom Video SDK authenticates users joining video sessions with JWT (JSON Web Token) signatures, according to the Video SDK authorization reference in the partner-built Zoom plugin for Claude, in the anthropics/knowledge-work-plugins repository. Your web page should not create those signatures. They must be generated server-side, because signing uses your SDK Secret and keeping the work on a server is what protects it. The reference lists exposing the SDK Secret in client code as something never to do, so the secret stays on your server and the signature is produced there.